A round's `vN/` folder is the record that `/claude-api hillclimb` produces for round N while improving a Claude-powered app against a fixed eval, including results, transcripts and the change that was applied. Writing it locally is not enough on every host. When the session or machine is ephemeral, for example a CI runner or a remote session, the folder for each round should also be copied to storage that outlives that environment. The copy is made in addition to the normal local write.